Converted Anthropic events at a marathon registration site all appear dated January 1970. The developer had turned each timestamp into seconds and written it to a field that holds milliseconds.

When a Security posture activity from the Compliance API is mapped to the Open Cybersecurity Schema Framework (OCSF) 1.6.0, its `created_at` field is used twice. For the `time` attribute, convert the RFC 3339 string to milliseconds since the Unix epoch and truncate the result to a whole number. For `metadata.original_time`, copy the string unchanged. One sample value produces both:

```json
{
  "time": 1794495872517,
  "metadata": { "original_time": "2026-11-12T15:04:32.517208Z" }
}
```

The digits below a millisecond (`208` here) are cut from `time`, and they remain available in `metadata.original_time`.